`queued_turn_count` is an optional field on result messages in the Claude Agent SDK for TypeScript, added in version 0.3.243. Its value is the number of queued user sends that were still pending when the result was produced. A host application reads it to know whether another turn, and another result message, will follow the one it just received.